**`prefix_mismatch_behavior` does not govern cross-account drops**

`prefix_mismatch_behavior` handles history edits, so it has no effect when a Claude Sonnet 5.5 `thinking` block is dropped because a different, unlinked account sent it. That case is routing between accounts. On the Claude API and Google Cloud Vertex AI, a request carrying the preserved-thinking beta header gets the drop reported in this form:

```
{"type": "thinking_dropped", "reason": "organization_binding_mismatch", "path": ...}
```

Without the header, the block is dropped silently.